# CMEK trade-off ledger: what you hold and what it costs

Customer-managed encryption keys (CMEK) place a key from your key management service (KMS) over the data keys that encrypt your data stored at Anthropic. This ledger sets out both sides for a team weighing the feature.

## What you hold

- **Custody of the key.** It stays inside your KMS at all times, and Anthropic keeps no copy. Only data keys cross between Anthropic and your cloud; your data is not sent to the KMS.
- **A choice of provider.** AWS KMS, Google Cloud KMS, and Azure Key Vault can each host the key.
- **A record of use.** Your cloud's audit log can capture every operation Anthropic performs with the key.
- **A choice of location.** The key is allowed to sit outside the US.

## What it costs

- **A possible bill.** Your cloud provider might charge for the key.
- **A little latency.** Wrapping a data key (encrypting it with your key) or unwrapping it takes a round trip to your KMS each time, which can slow reads and writes of stored data a little.
- **More latency at a distance.** On Claude Platform and Claude Enterprise, Anthropic processes all encryption operations in US regions, so a non-US key pays some extra latency. Each KMS setup page names the regions with the lowest latency.
- **Logging setup.** Where audit logging has to be turned on, the setup page lists that step as a prerequisite.
- **Log interpretation.** Some AWS CloudTrail entries are expected errors, so whoever reads the log needs to know that.